**MCP sign-in with a provider that accepts only one port**

Signing in for MCP in Claude Code involves a local port, and some providers accept just one. On December 9, 2026, version 2.1.341 changed the way Claude Code picks this port. Anyone whose provider has that restriction should specify the accepted port directly, and the option for doing so is `--callback-port`.